An instructor at a community college is planning a short evening course on building chat bots for Zoom. She needs a ready sequence of lessons that begins with sending a first message and builds up gradually.

Zoom's `chatbot-nodejs-quickstart` fits, according to the Team Chat samples reference in the Zoom plugin for Claude, found in Anthropic's `knowledge-work-plugins` repository. It is an official tutorial series of 9 episodes, covering setup through advanced features:

1. Setup and sending messages
2. Handling events
3. Slash commands
4. Markdown and emojis
5. Reactions and interactive messages
6. Threaded replies
7. Searching messages via API
8. Scheduling messages
9. Zoom Workplace App integration

The instructor could give each episode its own session. The project is written in Node.js and lives at https://github.com/zoom/chatbot-nodejs-quickstart.